**List Tunnels response fields**

The response of List Tunnels (`GET /v1/tunnels`) in the Claude API's Tunnels API has two fields. `data` is an array of `BetaTunnel` objects, the tunnels themselves. `next_page` is either a string, the pagination cursor for the next page, or null when no more results exist. The Tunnels API is in research preview, requires the `anthropic-beta: mcp-tunnels-2026-06-22` header, and may change without a deprecation period.